# Choosing between `/loop` and `/schedule` in Claude Code

Claude Code has two ways to repeat work without retyping the request. The choice depends on where the work has to run and for how long.

**Pick `/loop` when the task can run on your own machine.** `/loop` is a bundled skill that ships with the CLI. It schedules a recurring task locally, for up to 3 days at a time. You give it an interval and a command. The Claude Code team runs loops such as these:

```
/loop 5m /babysit          # auto-address review, rebase, shepherd PRs
/loop 30m /slack-feedback  # auto put up PRs for Slack feedback
/loop 1h /pr-pruner        # close out stale PRs
```

A loop pairs well with a skill, which is a repeatable workflow saved as `.claude/skills/<name>/SKILL.md`. The team suggests experimenting with turning your most common workflows into a skill plus a loop, so that the workflow runs on an interval.

**Pick `/schedule` when the job must continue after you close your laptop.** Scheduled jobs run in the cloud. You describe the job in ordinary language:

```
/schedule a daily job that looks at all PRs shipped since yesterday and updates our docs based on the changes. Use the Slack MCP to message #docs-update with the changes
```

| Question | `/loop` | `/schedule` |
| --- | --- | --- |
| Where does it run? | Locally | In the cloud |
| How is it specified? | An interval plus a command | A natural-language description |
| What should you watch for? | The limit of 3 days at a time | Off by default |

Scheduled cloud jobs may also be disabled by your organization's policy. If `/schedule` returns "not available", your admin has likely not enabled it for your workspace.